Workload Identity Federation (WIF) suits code that runs in CI, on a server, or in a cluster and needs to call the Claude API. It authenticates with short-lived tokens, so there's no key to create, copy, or rotate. WIF has one prerequisite, an identity provider, which is a service that gives the workload a signed token saying what it is. On a host that provides no such token, use a Developer API key.